**Q: We've relied on `compaction_control` in the Anthropic Python SDK for a while. I figured it would carry over to 1.x unchanged. Right?**

It does not carry over. Code that uses `compaction_control` breaks on the `anthropic` Python SDK 1.x, and the replacement is server-side compaction. This is a breaking change, so it belongs in the same piece of work as the upgrade from 0.x.

Search the project for `compaction_control` and move each use to server-side compaction. Then repeat the search to confirm nothing is left, run a type checker such as `pyright` or `mypy` if the project has one configured, and run the test suite if it works without credentials.